Because suppliers set their prices against the usage total in an RFQ (request for quote), that number should be calculated rather than retyped. Code run over the data rows produces the units consumed, the count of purchase orders, the count of receipts and the window they cover. Every result appears with its filter and as-of date in the figures block that `shared/computed-figures.md` describes. This requirement belongs to Step 3 of `supplier-quote-request`, a skill in Anthropic's Claude for Manufacturing plugin.